Creating a restrictive custom role won't take a feature away from a Claude Enterprise member who already receives it from a role on another of their groups. A single granting role is enough for access, provided the feature is enabled at the organization level. Restrictions on the Claude Mobile apps run the opposite way, because one restricting role among the member's custom roles makes the restriction hold. For everything else, the rule is that permissions are additive: the member ends up with the union across roles.